claude-md-improver, a skill in the CLAUDE.md Management plugin of anthropics/claude-plugins-official, tells Claude to propose targeted additions only when updating a CLAUDE.md file, focusing on genuinely useful information. It names five kinds: commands or workflows discovered during analysis, gotchas or non-obvious patterns found in code, package relationships that weren't clear, testing approaches that work, and configuration quirks. The rule is one of the update guidelines that the skill marks as critical in its Targeted Updates phase.